`Claude didn’t get the access it needs` is an error in Claude Desktop on 3P when it connects to Claude Models on Google Cloud (Anthropic managed), the Claude API that Anthropic operates and that is billed through Google Cloud. The check for this error concerns what the user did during Google sign-in. Google's permission page has a checkbox, and the administrator should confirm that the user selected it.